Halfway through a cost estimate, a home-renovation assistant stops writing. Its developer checks the HTTP status of the streaming call to the Claude API, finds 200, and waits for the SDK to try the request again. Nothing further happens.

Both observations are expected. The Claude API returns HTTP 200 as soon as a stream starts, so a failure that comes later can no longer be expressed as an error status. The API reports it as an error event, a message sent inside the stream itself. The Anthropic SDK does not retry a request that ends in an error event, so the failure goes straight to the application.

The assistant needs its own handling around the code that reads the stream. In Python the event is raised as `anthropic.APIStatusError`, and `e.type` shows what kind of error it was, for example `"overloaded_error"`.